**A connection-failed screen on Monday morning**

Three tickets reach a helpdesk technician at a shipping company. An accountant's Claude pane in Excel says the connection failed, a manager keeps being sent back to sign in, and a new hire cannot find the add-in at all. The company connects through Amazon Bedrock.

The command for such problems in Claude for M365 belongs to the `claude-for-msft-365-install` plugin and runs inside Claude:

```
/claude-for-msft-365-install:debug
```

It diagnoses connection failures, sign-in or admin-consent loops, an add-in that does not appear, and stale config after a manifest update. Triage starts from the symptom. The technician asks the accountant to use "Copy error details" on the connection-failed screen and pastes the result in, which the command reads. It also explains how each connection path works, so most third-party platform questions can be resolved without escalating.